The agent teams pattern, one of five in Anthropic's April 10, 2026 post "Multi-agent coordination patterns," has a coordinator spawn persistent worker agents, called teammates, that work autonomously. The post names two difficulties: teammates must be independent, and completion is harder to detect. Shared resources compound both. When several teammates operate on the same codebase, database or file system, two of them may edit the same file or make incompatible changes. Anthropic concludes that the pattern requires careful task partitioning and conflict resolution mechanisms.